`client.messages.count_tokens` in the Anthropic Python SDK counts the tokens in a file or string for a Claude model. The text is passed as the `content` of a user message, and `model` holds the ID that inference will use. The client is created with `Anthropic()`, imported from the `anthropic` package. This example counts a file named `CLAUDE.md` against `claude-opus-5-6`:

```python
from anthropic import Anthropic

client = Anthropic()
resp = client.messages.count_tokens(
    model="claude-opus-5-6",
    messages=[{"role": "user", "content": open("CLAUDE.md").read()}],
)
print(resp.input_tokens)
```